**Retrieve Message Batch results (Claude API)**

Retrieve Message Batch results is the Claude API endpoint that streams the results of a Message Batch as a `.jsonl` file. A Message Batch is a batch of Message creation requests. The endpoint uses `GET`, identifies the batch with `message_batch_id`, and ends in `/results`:

```
GET /v1/messages/batches/{message_batch_id}/results
```

Without the `/results` suffix, the path belongs to a different endpoint, Retrieve a Message Batch, which can be used to poll for the batch's completion.